**Counting attempts: a planning calculation for the Anthropic Go SDK**

A nightly Go job sends 200 calls to `client.Messages.New()`. How many attempts against the Claude API can that become in the worst case?

Each call makes one first attempt plus its retries. The Anthropic Go SDK allows 2 retries unless told otherwise, so a call that keeps hitting a retryable error is tried three times, and the ceiling is 200 × 3 = 600. With `option.WithMaxRetries(0)` on the client, retries are off and the ceiling is 200.

Now give ten important calls a larger allowance. The same option, passed as a trailing argument, replaces the client's setting for that one request:

```go
client := anthropic.NewClient(option.WithMaxRetries(0))

// params is an anthropic.MessageNewParams
message, err := client.Messages.New(context.TODO(), params, option.WithMaxRetries(5))
```

The ceiling becomes 190 × 1 + 10 × 6 = 250.

The ceiling is reached only through retryable failures. For most methods, `client.Messages.New()` included, these are connection errors, timeouts, 408 Request Timeout, 409 Conflict, 429 Too Many Requests and 5xx server errors. A response header can overrule the status for these methods: `x-should-retry: true` or `x-should-retry: false` decides when present. The elapsed time is harder to predict than the count, since the SDK pauses for as long as `retry-after` specifies and otherwise applies a short exponential backoff.

Some create methods need different arithmetic. To avoid duplicate resources, `client.Beta.Agents.New()` and similar methods retry only after a 429 or when the SDK could not connect and never sent the request, even if the response says `x-should-retry: true`.